A developer at a public library has given her Claude Agent SDK agent a function that checks whether a book is on the shelf. She labelled it `lookup` and described it as "helper", and she now wonders what Claude has to go on when a patron asks about availability.

Two parts of a custom tool definition matter here. The name is a unique identifier that Claude uses to call the tool. The description says what the tool does, and Claude reads it to decide when to call the tool. A word like "helper" tells Claude nothing about the right moment, so she rewrites both in Python:

```python
@tool(
    "check_availability",
    "Check whether a book is currently on the shelf, given its ISBN",
    {"isbn": str},
)
async def check_availability(args: dict[str, Any]) -> dict[str, Any]:
    return {"content": [{"type": "text", "text": "..."}]}
```

In TypeScript, the name and description are likewise the first two arguments to `tool()`.